One hour after it is issued, the access token that a backend uses for automation on its own Zoom account stops being valid. There is no refresh token to exchange, so the app asks for a new access token. That is how token lifetime works in Zoom's S2S (Server-to-Server) OAuth flow, and the partner-built Zoom plugin for Claude advises in its OAuth guide that the token be cached with a time to live, or TTL.